Structured outputs provide guaranteed schema conformance for Claude's responses. The feature left beta on the Claude API on January 29, 2026 for Claude Sonnet 4.5, Claude Opus 4.5 and Claude Haiku 4.5. That release removed the beta header requirement, expanded schema support and improved grammar compilation latency. As of that date, structured outputs were still in beta on Amazon Bedrock and Microsoft Foundry.